# True or false: five claims about Enterprise Frontier Safeguards

Each statement below concerns Enterprise Frontier Safeguards (EFS), a beta feature set up in the Claude Console for Claude Platform.

**"Once my organization has access, its traffic runs under EFS."** False. Access and activation are separate steps, and getting access leaves EFS off in every workspace. Access does have one organization-wide effect: it turns on the Compliance API. An organization also can't remove its own access later and has to ask its Anthropic account team.

**"I can apply EFS to one model inside a workspace."** False. A workspace with EFS turned on applies it to all requests, whichever model they call. Splitting traffic means creating separate workspaces, and the Default Workspace can't be the one that uses EFS.

**"Our Business Associate Agreement (BAA) extends to EFS."** False. EFS is not a HIPAA-eligible service and falls outside the BAA, so protected health information (PHI) must never be sent to an EFS workspace. On Claude Platform, accepting the terms grants access only to organizations that process no PHI, with or without a BAA.

**"A customer-managed key can be skipped."** True. Among getting access, attaching a key and using customer-owned storage, the key is the only optional step. Attaching one is permanent, turns off some features, and can permanently turn on Access Transparency, which records access by Anthropic personnel to covered data.

**"EFS costs nothing at all."** False. Anthropic charges no fee for EFS, but the cloud provider bills for storage, reads, writes, key operations and any applicable network transfer. Anthropic reaches the bucket from its own regions, which can affect the transfer costs.